**Q: Claude Code already ships with `/verify`, so it gets run before each commit out of the box, right? I also have a plugin with a skill called `simplify`.**

Neither one triggers it. In Claude Code v2.1.286 or later, the instruction to run a `verify` or `simplify` skill right before each commit (except for changes to docs or tests) depends on where the skill loads from. Bundled skills, plugin skills and skills from your claude.ai account don't count.

At session start, the skill must load from the enterprise, personal (`~/.claude/skills/`) or project (`.claude/skills/`) location. A `.claude/commands/` file with the same name also qualifies when it loads from one of those locations. Claude must also be able to invoke the skill, and `includeGitInstructions` must not be turned off.